Support agents closing 31% more conversations daily, with an AI system involved in 99% of conversations, is the enterprise-scale result in Anthropic's case study on Intercom. Training time and costs to serve went down, resolution rates reached up to 65%, and customer satisfaction scores stayed stable across global support operations. The case study offers these figures as evidence that Intercom's Claude-powered agent Fin can scale, and attributes them to the large enterprise Lightspeed.